**Can I tell the summarizer what to hold on to? My Go agent collects URLs and I want them to survive compaction.**

You can pass your own summarization instructions. In the Anthropic Go SDK's tool runner, `CompactBeforeNextTurn()` accepts the same config as the `Compaction` field of `BetaMessageNewParams`. An empty `anthropic.BetaCompactionConfigUnionParam{}`, the zero value, stands for `{"type": "summarize"}`. To add instructions, fill in `OfSummarize`:

```go
runner.CompactBeforeNextTurn(anthropic.BetaCompactionConfigUnionParam{
	OfSummarize: &anthropic.BetaSummarizeCompactionParam{
		Instructions: anthropic.String("Keep the page URLs found so far."),
	},
})
```

The runner then replaces its message history with the summary that comes back. Compaction needs the `compact-2026-09-04` beta, and the runner doesn't add it, so include `anthropic.AnthropicBetaCompact2026_09_04` in `Betas` when you create the runner.